# Troubleshooting: Claude Desktop cannot reach a host in a third-party deployment

These entries apply to third-party (3P) deployments of Claude Desktop and give the release that introduced each behavior.

**No updates arrive, and the network blocks `api.anthropic.com`.**
Set `updateViaUpdatesHost` to `true`. The setting arrived in v1.26832.0 (2026-08-06) with a default of `false`. It moved the update feed to `releases.claude.com`, which serves only the desktop update check and carries no model API. Installer downloads kept coming from `downloads.claude.ai`, so check that host too.

**After an update, the app does not connect to the inference gateway.**
Look for an unanswered prompt at launch. From v1.28929.0 (2026-08-11), users had to approve `inferenceGatewayBaseUrl` when a bootstrap server (the server that delivers configuration) supplied it and device management had not set the bootstrap URL. The app held off connecting until the user chose Allow. It asked once, including on the first start of an existing install, and again whenever the address changed. To approve it for all users ahead of time, set `trustBootstrapDelivery` to `true` in the device-management profile or local configuration file.

**A host in `coworkEgressAllowedHosts` works on one port only, or not at all.**
Check the entry's suffix. Version 1.26832.0 allowed an optional `:port`, as in `internal.corp.com:8443` or `*.corp.com:8443`, which limited the entry to that port. An entry with no port kept allowing any port. An invalid entry was dropped by itself, with a warning in the logs. At release the limit covered the sandbox's web fetch, and shell egress was waiting for an updated virtual machine image. Version 1.32352.0 (2026-08-17) extended the suffix to shell commands and package installs in Cowork sessions.

**The Code tab reaches other ports on a port-scoped host.**
In v1.26832.0 the Code tab read such an entry as its bare host, with any port allowed.